To decide whether Anthropic stores the inputs and outputs of a given product under a customer's agreement, three questions help. Is it an eligible Anthropic API? Is it an Anthropic product running on the customer's Commercial organization API key, as Claude Code does when accessed via the API? Is it Claude Code for Enterprise plans? Those are the only cases to which a zero data retention (ZDR) agreement extends. The word "eligible" matters, and Anthropic's developer documentation describes which APIs qualify. Exceptions for law, misuse and harm remain in every case.